# Replying to a vendor who says their Agent Skill "already passed a scan"

A vendor offers an Agent Skill (a directory of instructions and scripts for Claude) and asks you to waive review because it passed Claude Enterprise's Skill content scanning. Here is a reply an enterprise architect could send.

> Thank you for the scan result. We will still audit the Skill in full, for three reasons.
>
> First, scanning looks for signs of malicious behavior such as hidden code execution, data transfer to an outside service, and instructions that tamper with Claude's safeguards. We value that, and organizations with scanning available should enable it. It is a complement to manual review and not a substitute.
>
> Second, we plan to deploy through the Claude API. Uploads to `/v1/skills`, including those made in the Claude Console, are not scanned, so our safeguards there are the review checklist and version pinning.
>
> Third, we treat installing a Skill like installing software on a production system. A malicious one could direct Claude to run arbitrary code, access sensitive files, or transmit data externally, so we never deploy from an untrusted source without a full audit.
>
> Our reviewers will:
> 1. read everything in the Skill directory;
> 2. run the scripts in a sandbox to verify their behavior;
> 3. look for adversarial instructions;
> 4. look for network calls and external URL fetches;
> 5. confirm that no credentials are hardcoded;
> 6. identify the tools and commands Claude is told to run;
> 7. confirm redirect destinations;
> 8. confirm that no data exfiltration patterns are present.
>
> Please send the complete directory, including referenced files and resources.

The same eight steps apply when the Skill comes from an internal contributor.